# Configuration review: an authorization server connection for Claude Tag

A colleague proposed these settings for connecting an authorization server through Claude Tag's federated agent access. Claude will use the access token that the server returns to call a GraphQL API.

```text
Token endpoint host:  auth.example.com
API Claude calls:     api.example.com, path /graphql
Allowed API hosts:    *.example.com
Allowed API paths:    /*
Plan if blocked:      add the path under Path prefixes later
```

**Comment 1, on the wildcard host.** `*.example.com` covers `auth.example.com`, where the token endpoint lives. The connect dialog accepts that only because **Allowed API paths** has an entry, and the rule is evaluated again on each request. Since the API has its own host, list just `api.example.com`. The same narrowing, made under **Allowed hosts** in the **Edit connection** dialog, is the fix for the 403 saying the allowed hosts include the credential's own token endpoint. If both services shared a host, we would move one, or remove the server and reconnect it with **Allowed API paths** listed.

**Comment 2, on `/*`.** The asterisk isn't a wildcard here. It matches only a literal `*`, so `/graphql` stays uncovered. List the real path, with identical capitalization.

**Comment 3, on the fallback plan.** Changing **Path prefixes** in **Edit connection** doesn't add an allowed API path. When Claude gets the 403 "this credential lists allowed API paths", either steer it to a path under a listed one, if it chose wrongly, or change the allowed API paths.

**Comment 4, on diagnostics.** If Claude later reports HTTP 502 `injection failed` on this connection, read the server's log for the `POST` to the token endpoint, so confirm that we can reach that log.